An AI diligence statement is a transparent acknowledgment of the role that AI, such as Claude, played in a piece of work. It is paired with the author's commitment to take responsibility for the final output. The statement serves as a "methods section" for the AI collaboration and covers three things: what the AI did, what the person did, and how the result was verified.